**I've used WeTransfer for years. I assumed that files sent through the Claude plugin go out via some separate account and skip my plan's restrictions. Is that so?**

No. Every transfer made through the WeTransfer plugin for Claude is created in your own WeTransfer account. That has two consequences. The transfer appears in your transfer history, so you have a record of what was sent from the chat. It also follows the limits and the expiry of your WeTransfer plan, so sending from Claude does not get around them. This holds for every transfer, both those shared as a download link and those emailed to recipients.